Why would Claude Fable 5 finish a long task almost never using a mid-task messaging tool that it was given? A definition alone is not sufficient, and the model rarely calls such a tool unless the system prompt asks for it. The fix has two parts. One tells the model to pass content that the user must read verbatim, such as a partial deliverable or a direct answer, to the tool between other tool calls. The other restricts the tool to user-facing content and excludes narration and reasoning. This wording is the elicitation language paired with `send_to_user`.